A general counsel runs a software firm with offices in Los Angeles and Austin. He wonders whether one written rule can cover both offices or whether he needs two separate documents. The `policy-drafting` skill in the employment-legal plugin of Anthropic's claude-for-legal repository was written around this tension: in its own words, "A policy that's right for California may be wrong (or unnecessary) in Texas." Its answer is a layered document. Claude drafts one core policy that applies everywhere, then generates state supplements only where the company's jurisdictional footprint (the states and countries where it has employees) requires different rules. The output also flags where the law is currently shifting. The general counsel therefore reviews a single shared text plus short add-ons for the places that need them, with the unsettled areas already marked.